**Questions a brand designer asks about the Claude button**

Applications that offer sign-in with Claude or Linked billing show a Claude button, a control with the Claude logo followed by a short phrase. Both features belong to Claude Platform OAuth, a Beta Service whose endpoints, parameters and behavior can change and which might not be suitable for production use.

*Can the button take on our brand color or typeface?*

No. Its font and colors are fixed, and so is the proportion between the logo and the words. Two choices remain open to you: how large the button is, and whether it is the light or the dark version.

*What are the exact colors of the two versions?*

| Part | Light | Dark |
| --- | --- | --- |
| Background | `#FFFFFF` | `#141413` |
| Background on hover | `#F5F4ED` | `#262624` |
| Text | `#141413` | `#FAF9F5` |
| Border | `#87867F` | `#73726C` |
| Logo | `#D97757` | `#D97757` |

*Does the logo change color on the dark button?*

It does not. The logo is `#D97757` in both versions. Note also that `#141413` has two jobs: it is the text color of the light button and the background of the dark one.

*Our iPhone app has no HTML. Do these rules still apply?*

Yes. A button built without HTML, as in a mobile or desktop app, draws the logo from `claude-logo.svg`, an SVG with the viewBox `0 0 24 24` and the fill `#D97757`. It takes the colors in the table and the same sizes as the web button. If you change its size, those sizes scale together the way they do on the web.

*Is the billing button styled differently from the sign-in button?*

No. The two buttons have one design.